**Incident review: a files-only server that couldn't recover**

*Background.* A Claude Enterprise organization used Inference hooks, in which Anthropic asks the organization's AI security server for allow or deny verdicts. The team had rules only for uploaded files. Its Python routing looked like this, where `is_file_frame` and `scan_file` are the team's own helpers:

```python
def route(frame):
    if is_file_frame(frame):
        return 200, scan_file(frame)
    return 501, None
```

*Trigger.* The file scanner slowed down and file frames timed out. Timeouts are webhook failures, a category that also holds non-200 statuses (including redirects), unreachable endpoints and unparseable or oversized bodies. None of these failures became a deny; the failure handling setting determined whether each file was blocked or proceeded uninspected.

*Spread.* The sustained failures tripped the circuit breaker. Anthropic stopped contacting the server and applied failure handling to every request. Prompt, tool call and file frames all feed one breaker, so file failures can halt every kind of check. Prompts sent by **Test connection** aren't counted.

*Why recovery stalled.* From 3 minutes after the trip, Anthropic sent its signed synthetic prompt (`source.application` set to `config-test`, no user content) at most about once per minute. The scanner was healthy again, but the prompt hit the 501 branch. Each failure left the breaker tripped, whereas any valid verdict would have reset it.

*Fix.*

```python
def route(frame):
    if is_file_frame(frame):
        return 200, scan_file(frame)
    return 200, {"action": "allow"}
```

The fallback answers the recovery prompt. It also gives the correct response to an unrecognized top-level `type`: an allow verdict instead of an error that counts toward the breaker. The file branch has to be in place before an Owner turns on **Check files**, since a server that allows unknown frames and lacks file rules allows every file.